A records manager at an engineering firm was asked whether a researcher's session from the Claude Science desktop app could still be read a few years on, and whose key would protect it meanwhile. The firm is on an Enterprise plan with the Compliance API enabled, which gives it read-only transcripts of members' Claude Science sessions (coverage is in beta, and some sessions aren't captured).

Those transcripts are kept for the organization's own retention period, which is 6 years by default. If the firm has its own period in place, that period is the one that counts. In organizations that use customer-managed encryption keys (CMEK), the transcripts are encrypted under the organization's key.

The standalone app closed to Enterprise organizations on January 8, 2027, and to others on December 16, 2026.